To test its failure screens, a team building a plant-identification app wants a fake server that answers the way the Claude API does when something goes wrong. They need to know which fields the mock must include.

The Claude API always returns errors as JSON in one shape. A top-level `error` object always holds a `type` and a `message`. Beside it sits `request_id`, an identifier that makes tracking and debugging easier. A realistic fixture looks like this:

```json
{
  "type": "error",
  "error": {
    "type": "not_found_error",
    "message": "The requested resource could not be found."
  },
  "request_id": "req_011CSHoEeqs5C35K2UUqR7Fy"
}
```

The outer `type` reads `"error"`, while the inner `error.type` names the kind of failure. The app's tests can check that all three values are logged, including `request_id`. The values in these objects can expand under the API versioning policy, so the tests should not assume a closed list of types.